**We pick Claude models and prompts by gut feeling and then argue about it. Is there a short course on testing them properly?**

"Introduction to evals" on Claude Academy fits that need. An eval is an evaluation, and in this course you build a small one on your own data. You then use it to choose a Claude model and a prompt from evidence, which gives your team results to settle the argument with. The course takes 1 hour and consists of 4 lessons and 1 quiz.